**Denying a spend limit increase without an email to the requester**

By default, Anthropic emails the requester when their spend limit increase request is denied through the Claude API. A call with the empty body `{}` therefore triggers that email. To deny the request without it, the call to Deny Spend Limit Increase Request sends this JSON body instead:

```json
{"suppress_notification": true}
```

That optional boolean, `suppress_notification`, is the single body parameter of `POST /v1/organizations/spend_limit_increase_requests/{spend_limit_increase_request_id}/deny`.